**More "users" than employees**

Finance partner Idris opens the weekly Claude Code report and sees an active-user figure larger than the engineering headcount. The report takes its number from how many sessions were started.

The underlying OpenTelemetry metric, `claude_code.session.count`, is emitted when a session starts, and it isn't a count of active users. It goes up without adding an active user when one person starts many sessions, or when a session receives no prompt.

A better figure comes from counting distinct `user.account_uuid` values on `claude_code.user_prompt` events, or on `claude_code.token.usage` if only metrics are exported. Setting `OTEL_METRICS_INCLUDE_ENTRYPOINT=true` adds `app.entrypoint`, so the count can be compared across surfaces. Idris should know that `user.account_uuid` doesn't identify people in Claude Tag channel sessions and is missing from sessions with no Claude account.